**Which 0.20.0 features to postpone while a downgrade is still possible**

Going back to an older release of self-hosted Claude Managed Agents gets much harder after two events on 0.20.0. The first is any workflow run: from then on, a backup restore is the only rollback, and it discards later writes. Dynamic workflows ship enabled, so prevent runs by setting `workflows.enabled` to `false` (in `compose.config.yaml` on Docker Compose, or under `server.config` on Kubernetes). The second is running servers with skills kept in a bucket, which leaves 0.18.0 and earlier unable to start on your database. That option is `skills.store`. Adopt both only after deciding to stay on 0.20.0.